"Working at the frontier: How Cursor knew Claude Fable 5 was ready for the hardest 1% of problems" is an Anthropic customer story published on July 17, 2026. Its subject is Nate Schmidt, an engineer at Cursor, the AI coding agent for building professional software. Schmidt works on evals and model behavior, and his job is to evaluate frontier models on their ability to tackle long-running, real-world engineering problems. The piece describes why and how Claude Fable 5 changed his view of what coding agents can do.